**A dashboard gets thinner answers from remote sessions**

Henrik built an internal tool that connects to his team's self-hosted Claude Code sessions and asks each one for its settings, permission rules and hooks. After an upgrade, some replies came back shorter and others were refused. His first fear was that the rules had been dropped from the sessions.

They were not. Claude Code 2.1.325 (November 13, 2026) changed requests for settings, permission rules, hooks or status over a cloud or self-hosted session's connection to return less or be refused. What applies in the session was left unchanged, so the same rules and hooks stay in force.

Henrik adjusts the tool to handle reduced or refused replies, and he stops treating a missing entry in a reply as proof that the session lacks that setting.